A consultant's Zoom bot posts periodic recaps during client calls. She also wants the timer to stop when the call ends, followed by one fuller write-up that says who owns each task.

The OpenAI/GPT summarization example in the partner-built Zoom plugin's RTMS skill does both in the `onLeave` handler of the `@zoom/rtms` client. It first calls `clearInterval(summaryInterval)` to stop the 5-minute summaries, then asks `gpt-4` for a final summary:

```javascript
client.onLeave(async () => {
  clearInterval(summaryInterval);

  const fullTranscript = transcripts
    .map(t => `${t.speaker}: ${t.text}`)
    .join('\n');

  const summary = await openai.chat.completions.create({
    model: "gpt-4",
    messages: [
      {
        role: "system",
        content: `Create a comprehensive meeting summary with:
- Key topics discussed
- Decisions made
- Action items with owners
- Follow-up items`
      },
      { role: "user", content: fullTranscript }
    ]
  });

  console.log("Final Summary:", summary.choices[0].message.content);
});
```

The prompt requests key topics discussed, decisions made, action items with owners, and follow-up items.